An IP paralegal keeps a cheat sheet of commands for his team. He needs one line for first-time setup, one for starting over, and one for refreshing which outside tools are connected. All three come from the cold-start-interview skill in the ip-legal plugin of Anthropic's anthropics/claude-for-legal repository. The skill interviews a lawyer and writes a practice profile, the document that records how the practice does IP work. It takes two optional flags:

```
/ip-legal:cold-start-interview
```

```
/ip-legal:cold-start-interview --redo
```

```
/ip-legal:cold-start-interview --check-integrations
```

The bare command runs the interview. Adding `--redo` re-runs the interview on a plugin that is already configured. Adding `--check-integrations` re-probes integrations only and does not repeat the interview, which suits the moment after an MCP connector has been connected or disconnected.